# Code Review: A Chunk-Summarization Prompt for RAG

**Submitted code.** A Python pipeline for Retrieval Augmented Generation (RAG) summarizes document chunks with `claude-haiku-5-5` so that each summary can be embedded with its chunk. The draft prompt reads:

```python
prompt = f"Summarize this: {doc['text']}"
```

**Comment 1: context is missing.** The prompt in the Claude Cookbook RAG guide (July 2, 2024) gives Claude a short description of the whole knowledge base and includes the chunk's heading as well as its text.

**Comment 2: state the length and the purpose.** The guide asks for 2-3 sentences covering the key points and tells Claude that the summary will be a key part of the search pipeline for user queries. The goal of summary indexing is a more informative embedding that captures the chunk's essence and potentially matches user queries to relevant documents better.

**Comment 3: forbid preamble.** The response text is stored as the summary, so it should begin with the summary itself.

**Revised code**, where `knowledge_base_context` holds the description, `client` is the Anthropic client and `get_text` is the guide's text helper:

```python
prompt = f"""
You are tasked with creating a short summary of the following content from Anthropic's documentation.
Context about the knowledge base:
{knowledge_base_context}
Content to summarize:
Heading: {doc["chunk_heading"]}
{doc["text"]}
Please provide a brief summary of the above content in 2-3 sentences. The summary should capture the key points and be concise. We will be using it as a key part of our search pipeline when answering user queries about this content.
Avoid using any preamble whatsoever in your response. Statements such as 'here is the summary' or 'the summary is as follows' are prohibited. You should get straight into the summary itself and be concise. Every word matters.
"""
response = client.messages.create(
    model="claude-haiku-5-5",
    max_tokens=1024,
    messages=[{"role": "user", "content": prompt}],
)
summary = get_text(response).strip()
```

The call is made once for each chunk, with the prompt as a single user message, and `.strip()` trims the surrounding whitespace.